**Channel rules and member-limited self-hosted environments**

A channel rule in Claude Tag assigns an environment to Slack channels whose names match a pattern, such as `inc-*`, and normally goes ahead of the workspace or **Slack** page setting it's for. One exception is a self-hosted environment that's limited to some members. A rule doesn't replace it. When that environment is the workspace's or **Slack** page's setting that a matching channel would otherwise use, new sessions start on it rather than on the rule's environment.